**Worked example: answering questions about Fingerprint from its marketplace listing**

A team lead hears a colleague mention a Claude plugin called Fingerprint and asks three questions about it. The colleague opens the plugin's page in the Claude plugin marketplace, https://claude.com/marketplace/plugins/fingerprint, and answers each one in turn.

*Where is it listed?* The address settles this. Fingerprint appears among the plugins in the marketplace on claude.com, and its page offers an "Add to Claude" link that opens in a new tab.

*How is it described?* Directly under the name, the page reads "Fingerprint Device Intelligence". The colleague repeats that phrase word for word, since it is the description that the marketplace page gives for the plugin.

*What is known about who made it?* Here the colleague looks at the developer tier, a label on the listing that concerns the developer of the plugin. Fingerprint's tier is Verified. According to the marketplace's explanation, plugins with this label come from developers whose identity has been verified by Anthropic, so the colleague can say that Anthropic has verified the identity of Fingerprint's developer.

The colleague's written reply to the team lead fits in two sentences: "Fingerprint is a plugin in the Claude marketplace, described as 'Fingerprint Device Intelligence'. It has the Verified developer tier, meaning Anthropic has verified its developer's identity."